`claude -p` runs Claude Code non-interactively, and adding `--output-format json` or `--output-format stream-json` makes the output structured JSON. A script captures the run's result, session ID, usage, and cost from it. Use this interface when the script's job is to run Claude once and collect the outcome:

```bash
claude -p --output-format json "summarize this project"
```